WAG, the beta workload authorization grants feature that gets an OAuth access token for each agent in self-hosted Claude Managed Agents, places requirements on several components. The MCP server must use the streamable HTTP transport, at an `https` URL that has no query and no `%`. Every server must be on the latest release, and your API client must point at your own server. Access to self-hosted Claude Managed Agents is requested through your Anthropic account team.